A developer of a math-tutoring service sees requests succeed after she moves a session to a different Claude model. She can't tell whether the earlier reasoning was actually used, and she has been guessing by comparing answers side by side.

The Claude API reports this in the response's `input_transformations` field, which lists the thinking blocks that the API dropped or let through. It belongs to preserved thinking, the feature that determines which blocks sent back from earlier turns a model can use.

The field helps because several kinds of drop raise no error. Claude Opus 5.5, for instance, can't read Claude Fable 5.1's blocks, so the API drops them for that request and the call still succeeds. Failing blocks can also be dropped through `prefix_mismatch_behavior` when a request fails the prefix check on its earlier content. Logging `input_transformations` with each response gives her a record to inspect.